**`commands path not found: <absolute path>`**

`commands path not found: <absolute path>` appears on the **Errors** tab of `/plugin` in Claude Code, with the guidance `Check that the path in your manifest or marketplace config is correct`. The same message exists for `skills`, `agents`, and `hooks`. It means Claude Code resolved a path from `plugin.json` or the marketplace entry against the plugin root and found nothing there. Compare the absolute path shown with what's on disk, fix the path or create the directory, and run `/reload-plugins`.